**Question:** I learned long ago never to run `/rename` while Claude Code is busy, because it just sits in a queue with no message. Do I still have to wait?

**Answer:** That habit is out of date. Claude Code 2.1.70, released March 6, 2026, made `/rename` work while Claude is processing; earlier versions silently queued it. Run `claude --version` to see whether your install is 2.1.70 or later.

The same release improved compaction, the step that summarizes a conversation. It began keeping images in the request sent to the summarizer, which allowed the prompt cache to be reused and made compaction faster and cheaper.